Roughly twelve hours of work became twenty minutes in an early prototype, as Notion's team described it. In the product Anthropic describes, a task board is where people hand assignments to Claude, which gathers each task's surrounding meeting notes, docs, and connected data. Completed sites, decks, and code are returned to the workspace for people to review, and dozens of tasks proceed in parallel. The product is Notion's Custom Agents, which run on Claude Managed Agents.